Marta manages office leases for a coworking company. Her predecessor's summaries follow a tidy house layout, and she has been struggling to describe that layout in words for the developer who wires up Claude.

Showing the layout may be enough. In the multi-shot example of the Claude Cookbook guide "Summarization with Claude" (August 2024), a Python prompt for `claude-sonnet-5-5` included three documents with their sample summaries and asked only for bullet points, using the examples for guidance. The resulting sublease summary came back in the same format as the samples, with sections labelled `<parties involved>`, `<property details>`, `<term and rent>`, `<responsibilities>` and `<special provisions>`. Nothing in the prompt explicitly said to follow that format. The guide presents this as few-shot learning, where the model generalizes from a few examples to a new input. Marta hands the developer three of the old summaries with their leases.